**Q: We never set `autoModeEnabled`, so Auto mode is off in Claude Desktop by default, correct?**

That holds only on releases before v2.9939.2, which treat an unset key as `false`. Claude Desktop v2.9939.2 (2026-09-24) dropped that default and defined three cases for the managed key:

- **Unset:** the Code tab offered Auto mode, and new Code tab sessions started in it where the model supported it.
- **`true`:** the same, and Cowork offered it too. Cowork sessions still started by asking before each action unless the user had last picked "Automatically approve".
- **`false`:** Auto mode was removed from both tabs.

With the key unset, Auto mode stays off only on devices that have not updated. Set `autoModeEnabled` to `false` to remove it.